"Run your scan for the past 7 days and write this week's digest." is the message that begins every scheduled run of the Field monitor agent in Claude Managed Agents. The sentence is wrapped in a `text` content block, the block is wrapped in a `user.message` event, and the event is listed in the deployment file under `initial_events`:

```yaml
initial_events:
  - type: user.message
    content:
      - type: text
        text: |-
          Run your scan for the past 7 days and write this week's digest.
```